A vintage-car restoration shop uses an agent to hunt for rare parts, with several threads searching at once. Its developer wrote a watchdog loop that fetches the session's `usage` totals and halts the run when the cost passes five dollars, and now has to keep that loop alive beside every job.

Claude Managed Agents (beta) has a built-in replacement, the session budget, which is the recommended way to enforce a spend limit instead of polling `usage` and stopping the session yourself. A budget is a hard dollar cap enforced at public list rates. The platform prices the session's consumption continuously, and once the list cost reaches the cap it pauses each thread before that thread's next model request.

The amount is given in cents, so five dollars is `"500"`. With the budget set, the watchdog can go, and the Inspector's **Session** tab in the Console shows spend against the budget.